`~/.claude.json` and `.mcp.json` are the two files in which Claude Code keeps Model Context Protocol (MCP) server definitions. `~/.claude.json` holds two scopes: `local` servers sit under the entry for the current project, and `user` servers sit under the top-level `mcpServers` key. `.mcp.json`, located in the project root, holds `project`-scope servers, which are available to everyone who clones the project. The `claude mcp add` command writes these entries, so editing the files by hand isn't required, though knowing the locations helps with debugging and version control.